**Semgrep plugin for Claude Code: what does it scan, and for what?**

It scans files automatically after every edit. The plugin brings Semgrep's static analysis engine, the component that examines the code for problems, directly into the Claude Code workflow, so the checking happens inside the coding session. The issues that its claude.com marketplace listing names are injection flaws, hardcoded secrets and insecure patterns. Those three are given as examples of what the scan looks for, not as a complete catalog. Alongside the scanning, the plugin guides Claude toward producing secure code from the start.